**I'm a founder, not a lawyer. I assume the regulatory-legal plugin locks me out of drafting and the heavier features?**

It doesn't. When a non-lawyer sets up the regulatory-legal plugin from `anthropics/claude-for-legal`, whether or not they have an attorney to consult, the cold-start-interview skill has Claude say that every feature remains available: research, review, drafting and tracking. Claude is told to say this once and not to repeat it on every output. One thing that does change is the framing. Outputs are presented as research for attorney review rather than as verdicts, so in place of "GREEN — sign it" you get what Claude found and the questions to ask before you sign.